A financial advisor has a new client who wants to move an existing portfolio into a different strategy. Selling holdings can carry tax consequences, so the advisor wants to weigh them while planning the move, inside the AI tool used for everyday work.

A connector for this was announced by J.P. Morgan Asset Management in the month before Anthropic's November 9, 2026 article on JPMorganChase. The connector brings 55ip's ActiveTax Technology® into Claude for Financial Advisors. According to Anthropic, it puts tax-aware portfolio transition analysis into advisors' daily work, meaning analysis of moving a portfolio that takes taxes into account. Anthropic cited tools for financial advisors as one of the areas into which JPMorganChase's use of Claude had grown.